An IT manager is planning the agency's exit from Claude for Government Web and hopes staff can simply switch to a different browser tab, sparing his team a software rollout.

A rollout is part of the move. After leaving Claude for Government Web, people use Claude in the Claude Desktop app, which contains Chat, Cowork, and Code, and the agency's IT team deploys that app. The browser keeps only three jobs: signing in, viewing one's account, and administering. His plan therefore needs Claude Desktop on each user's device, along with the managed settings that connect the app to Claude for Government. Staff who ask where to hold their conversations should be pointed to the desktop app, not to a web page.